**Q: When Jamf compared AI platforms, what did it like about Claude's actual output, apart from procurement and admin controls?**

A: Anthropic's case study reports that, in Jamf's evaluation of several enterprise AI platforms, Claude stood out for the quality and nuance of its responses. This applied to the tasks Jamf cared about most: complex analytical work, long-form drafting and situations requiring careful reasoning. The context window also proved significant for Jamf's use cases involving large documents and technical content. These findings describe Jamf's assessment on its own priority tasks, in the evaluation that led it to choose Claude Enterprise for its workforce.